**Looking back on a month of Claude use from a phone**

A freelance translator does most of her work with Claude on the train, on an Android phone, and rarely opens a laptop. She wants to see a summary of how she has been working with Claude over the past month without going to a computer.

Claude's monthly recap covers this. It shows how a user works with Claude each month. Anthropic announced in its Claude changelog that the recap had become generally available and could now be opened in the Claude iPhone and Android apps, as well as on the web.

She can therefore look for the recap in the Android app itself. If it isn't there, one possible reason is timing: Anthropic said the recap was still rolling out, so it might not yet be on every account.